Multi round-trip requests (MRTR) let a Model Context Protocol (MCP) server gather client input through `InputRequiredResult` exchanges. When a server combines MRTR with task creation, SEP-2663, the Tasks Extension proposal created 2026-04-27, says it SHOULD resolve every MRTR exchange synchronously before responding with `CreateTaskResult`, the asynchronous task handle. A tool that needs elicitation over `InputRequiredResult` before creating its task is the typical example. The SEP is Final and preserved as a historical record, and the current specification holds authoritative requirements.